`override_user_selection` is a boolean field on the `org_model_default_updated` activity, which the Claude Compliance API returns from `GET /v1/compliance/activities` when an administrator changes an organization or role default model setting. The field says whether the default model is enforced as a fixed default. A fixed default resets members' own model selections at the start of each new conversation.